# Worked Example: Describing and Crediting the Train the Trainer Kit

A teacher plans to run an AI fluency session for colleagues using AI Fluency for pK-12 Train the Trainer, a course on Claude Academy. Her principal asks for a short note on what the materials are and where they come from. She works through three questions.

**What does the course provide?** For her as facilitator, there is a ready-to-run workshop deck, a facilitator guide, and grade-band exercises. Together they let her take colleagues through the same journey as the main course, AI Fluency for pK-12 Educators, in her own voice. For the teachers attending, there is a learner workbook that she hands out.

**Who holds the copyright, and what is the license?** The copyright is dated 2026 and is held by Anthropic and the American Federation of Teachers. The course is released under CC BY-NC-SA 4.0.

**Whose work is it based on?** It draws on the AI Fluency Framework, developed by Prof. Rick Dakan (Ringling College of Art and Design) and Prof. Joseph Feller (University College Cork).

Her finished note reads:

> Our session uses the AI Fluency for pK-12 Train the Trainer kit. I will lead with its workshop deck, facilitator guide and grade-band exercises, and each teacher will receive the learner workbook. Copyright 2026 Anthropic and the American Federation of Teachers. Based on the AI Fluency Framework developed by Prof. Rick Dakan (Ringling College of Art and Design) and Prof. Joseph Feller (University College Cork). Released under the CC BY-NC-SA 4.0 license.

The note keeps two credits apart: the copyright holders of the course and the developers of the framework beneath it.